**Labeling the "needs action" column in a print shop queue**

A print shop's dashboard lists the tool calls made by its Claude Managed Agents agent, which keeps chatting with staff while jobs run. The developer wants to highlight only the calls that can't advance without the shop's own software.

Async tools, the beta feature behind this behavior (select models, header `managed-agents-2026-04-01`), have a term for that state. A call **waits on you** while it needs one of these:

- a confirmation from your application, such as approval for a large print run
- a result from your application, such as a paper stock count
- a confirmation or result from your worker, in a self-hosted sandbox

Those are the rows to highlight. The client has to answer each such call when its event arrives, because the agent may be carrying on with other work at the same time.